A matter of days was all the neobank bunq needed to add Claude to its systems, as Anthropic's customer story about the bank reports. The bunq team attributed the quick testing and integration to its internal benchmarks and to a tool built in-house for managing different models, providers and configurations, its LLM router. It credited Anthropic's staff too, whose support it said ranged "from optimizing prompts to scaling up capacity."